Volatility surfaces get two tools in a Claude marketplace listing for financial market data: `fx_vol_surface` on the foreign exchange side and `equity_vol_surface` on the equity side. The same tool list contains `option_value` and `ir_swap`. All four of these identifiers come from the listing for the LSEG Connector, which provides access to London Stock Exchange Group (LSEG) data.